**Q: I want a single collector for all the telemetry from Claude Desktop on third-party (3P). Which protocol and port?**

The `otlpProtocol` key selects the transport and accepts `http/protobuf` (the default), `http/json`, or `grpc`. To receive the streams from the Claude tab, Code sessions, and the app with one OpenTelemetry collector, choose `http/protobuf` and point `otlpEndpoint` at the collector's OTLP/HTTP receiver, conventionally on port 4318:

```json
{
  "otlpProtocol": "http/protobuf",
  "otlpEndpoint": "https://otel-collector.example.com:4318"
}
```

The receiver must accept OTLP over HTTP in both protobuf and JSON encodings, as an OpenTelemetry Collector does by default, since the app's own event stream always arrives as `http/json`.